"AI Fluency for pK–12 educators" is a Claude Academy course made up of 10 lessons and 1 quiz, with a listed length of about 3 hours. Within the Claude for K-12 collection, it is the first item shown under the "Start here" heading, ahead of the Train the Trainer course and the "Claude for Teachers in action" tutorial.